Missing scopes on a Zoom app, or a user who has not consented again since the app's scopes changed, can each break access to the Zoom Team Chat API. Scopes are the permissions an app requests, for example `chat_message:write`. Both situations produce the same message, `Invalid access token, does not contain scopes`, as explained in the common errors list of the Zoom plugin's Team Chat OAuth setup example in anthropics/knowledge-work-plugins.